If you write one paging helper for both a project cost report and its name lookups, give it two exit conditions. Each repeat request sets `page` to the previous `next_page`, but the end is detected differently. For the Claude Enterprise Analytics API's Get Chat Project Usage and Get Project Usage, quit once `next_page` comes back `null`. For the Usage and Cost Analytics API cost report grouped by project (beta, Claude Enterprise only), quit once `has_more` reads `false`. Using an SDK or the `ant` CLI can spare you the loop.